To survive malformed input, the author of a crossword-publishing tool put a `try` inside the function that Claude calls to store puzzles. The handler never fires, yet the process still fails on some puzzles with a JSON error.

The function is run by the Claude SDK's Tool Runner (beta) with streaming and `eager_input_streaming` on. When tool-input JSON cannot be parsed at all, the Python and TypeScript tool runners surface the error from their iteration, so the guard belongs around the runner loop and not inside the tool.

Recovery is also different from a normal tool failure. The error is raised before the `tool_use` block completes, as also happens with the plain Python stream, so there is no `tool_use_id` to answer with an error `tool_result`. The handler re-issues the request instead, catches only that parse error, and caps the number of retries.